**Which Helm values files come along to 0.20.0, and what must I add?**

*Question:* We run self-hosted Claude Managed Agents on Kubernetes with one server values file and a few sandbox ones. What do I carry over for 0.20.0, and where do the files go?

*Answer:* Carry all of them. Copy the server values file, `cma-server-values.yaml`, and each sandbox values file (`cma-values.yaml` is one example) into the top directory of the newly extracted archive. Then add this line to every copy:

```yaml
release: 0.20.0
```

It belongs at the top level of the file, so don't nest it under another key. Setting it in the server file alone isn't enough, because each sandbox copy needs it as well. Without it, `helm upgrade` fails. Make the edit in the copies and keep your original files for a rollback.